# Change plan: moving verifiers to a new host near a key rotation

**Background.** A team verifies its Access Transparency transparency log (beta, Compliance API) with Anthropic's `axt-verify` and two in-house verifiers. A host move falls close to a planned rotation of the log's signing key.

**Step 1: read the announcement.** Planned rotations appear in the published key fingerprints at least 30 days before the switch date. The entry says what changes on that date and when to upgrade `axt-verify`.

**Step 2: prepare each verifier.**

- `axt-verify` has its keys built in, so upgrade when the announcement says to.
- The verifier that pins published fingerprints needs the new fingerprint and its switch date before the switch.
- The verifier that stores the verifier key set locally must fetch the set again when a signature carries a key hash it does not hold.

**Step 3: carry the state file over.** The checkpoint saved under the old key is still a valid starting point for the append-only proof.

```bash
export ANTHROPIC_COMPLIANCE_ACCESS_KEY="<your Compliance Access Key>"
axt-verify --org 25f6429a-3293-49bf-afed-cb312911554b \
  --state /var/lib/axt-verify/25f6429a-3293-49bf-afed-cb312911554b.state \
  run
```

**Step 4: read the first result on the new host.**

| Problem after the move | Exit status |
|---|---|
| State file cannot be read | `2` |
| State file belongs to another origin | `2` |
| Flag missing or malformed | `2` |
| `ANTHROPIC_COMPLIANCE_ACCESS_KEY` absent | `2` |
| State or `--save` file cannot be written | `3` |

**Step 5: confirm the rotation.** After the switch date, verify one checkpoint signed by the new key, and a consistency proof leading to it from the saved checkpoint. Each checkpoint commits to the log's whole history, so these two checks also cover every earlier entry.